A `user.interrupt` event, which stops threads in Claude Managed Agents (beta), ends no workflow run in a session with dynamic workflows. Naming one of a run's threads in `session_thread_id` stops nothing. The interrupt closes the pending tool calls of other child threads, but do not rely on it to close the pending tool calls of a run's thread.